**The Users tab in M365 Admin Center (Claude Office add-in)**

The Users tab is the place the debug command of Anthropic's claude-for-msft-365-install plugin sends an admin when the Claude Office add-in is not in a user's ribbon. It is reached through M365 Admin Center → Integrated apps → the add-in → Users tab. There the admin confirms whether the affected user, or a group the user belongs to, is assigned to the add-in. One limit applies to that check: nested groups aren't supported.